`allowedWorkspaceFolders`, the Claude Desktop managed configuration key that lists workspace folders, gained an exception in v6.28899.2 (2026-11-19). In local Code sessions, Claude became able to read plans in Claude Code's `plans` folder, and to write plans there in Plan mode, even though that folder lies outside the listed folders.